**Incident review (practice scenario): old attachments return `500` after a storage switch**

*Setting.* A team runs self-hosted Claude Managed Agents on one host and uses the Files API, which is in preview on self-hosted servers. The file store, meaning the place that holds each file's contents, can be a bucket or, for servers on one host, a directory. The team began with a directory.

*What happened.* An operator reconfigured the server to use a bucket. Within the hour, clients reported `500` errors for product photos that they had uploaded the month before.

*Cause.* The operator expected the files to follow the configuration. A file remains in the first store that held it, so the photos were still in the directory. Files in an earlier directory return a `500` error until the server is changed back to it.

*Recovery.* The directory had been kept, so the operator pointed the server at it again and the photos became usable. The bucket was also kept, because it held the files that clients uploaded during that hour. The server can still read an earlier bucket as long as it has access to it, so the team left that access in place.

*What would have made it worse.* Deleting the directory as cleanup would have removed the contents, and a database backup doesn't include them.

*Actions.*

1. Keep the earlier store after any change of store.
2. Before leaving a directory, list the files that clients still depend on.
3. Before leaving a bucket, confirm that the server retains access to it.
4. Back up the store separately from the database.